The office manager of a catering company pays employees and freelance servers through Gusto, and she wants to know where her month-end wage figures come from. The payroll cross-check in the month-end-prep skill, part of Anthropic's Small Business plugin, specifies two calls.

First, it tells Claude to call `list_payrolls` with `include=totals` and keep the payrolls whose `check_date` falls in the target month. From each `totals`, Claude reads `gross_pay`, `employer_taxes`, `employee_taxes` and `net_pay`.

Second comes `list_contractor_payments` for the same date range with `group_by_date=true`, taking `total.wages` and `total.reimbursements`.

One limit applies: these contractor totals cover US contractors only. The skill requires the footnote of the close packet, the files exported at the end of the close, to say so. Any freelancers she pays outside the US are not in that figure.